Someone taking over a Meta account, or wanting a health check or an audit of Meta or Facebook Ads, has a matching skill in PaidSync, the plugin that connects Claude to a user's own ad accounts. Among other things, it compares the pixel against reported results and looks at attribution windows, placements, delivery, structure and the status of the account. The skill's name is `meta-ads-audit`.